**How do I add a scope to an existing Compliance Access Key?**

*I created the key in claude.ai with only `read:compliance_activities`, and now I need `read:compliance_org_data` as well. I can't find an edit option.*

A Compliance Access Key cannot be edited that way. Its scopes are immutable: whatever you selected at creation is what the key holds for its whole life, so you can neither add a scope nor take one away.

The fix is replacement. Create a new key with the full set you want, in your case both `read:compliance_activities` and `read:compliance_org_data`, and then delete the old key. The same procedure applies in the other direction, when an existing key turns out to have more Compliance API access than its integration needs.